**I like setting up all my objects at the top, so I grab the stream before joining in my Zoom Video SDK for Web app. That should be fine, shouldn't it?**

It won't work. The media stream only becomes available once the session has been joined, so calling `client.getMediaStream()` before `await client.join(...)` gives you `undefined`. Reverse the order: wait for the join to finish, then fetch the stream.

```javascript
// WRONG - stream is undefined
const stream = client.getMediaStream();
await client.join(...);

// CORRECT - get stream after join
await client.join(...);
const stream = client.getMediaStream();
```